Headers arrive, and then the body never finishes. That is the symptom a developer at a ski resort sees when fetching past events from a lift-status agent, and he has spent an hour adjusting connection settings with no effect.

In Claude Managed Agents, the paginated endpoint is a plain GET that returns immediately, so a hang after the headers is abnormal. There are two likely causes. The first is calling the wrong path, since the two differ by one segment:

```
GET /v1/sessions/{id}/events          # paginated list
GET /v1/sessions/{id}/events/stream   # long-lived SSE stream
```

The stream is designed to stay open, with heartbeats, which looks like a hang to code that waits for the body to end. The second cause is a server-side stall. He should check the URL and report the hang, and he should not treat it as a client-configuration problem.